Five minutes before a budget meeting, a mobile developer realizes she might be asked about her Claude Code use over the past year. She wonders whether building a summary from that much session history will finish in time. With the Receipts plugin, it should. Its README says the plugin takes a few seconds to run: about 1 second for a week of history and about 5 seconds for a year. A number after the command sets how many days to cover, as in `/receipts 14`, while `/receipts week` covers the last 7 days. The result is a markdown report and an HTML receipt in her home directory, drawn from her own transcripts.